Holding a freshly issued access token, the developer of a C# weather-briefing service for small airfields is about to put it into `ApiKey`, the only credential property she has used with Claude so far.

The Anthropic C# SDK has a separate property for each kind of credential. `AuthToken` takes an access token, such as one that Workload Identity Federation issues. `ApiKey` takes a Developer API key. Her token belongs in `AuthToken`:

```csharp
using Anthropic;

// With an access token
AnthropicClient tokenClient = new() { AuthToken = "my-access-token" };

// With a Developer API key
AnthropicClient keyClient = new() { ApiKey = "my-anthropic-api-key" };
```

The matching environment variables are `ANTHROPIC_AUTH_TOKEN` and `ANTHROPIC_API_KEY`. Passing a credential explicitly is optional, since the client can also find one from a CLI sign-in or from federation. If several sources are present, the SDK's credential precedence rules decide which one wins.